`claude-opus-4-5-20251101` is the model ID of Claude Opus 4.5 on the Claude API. The same model also has a shorter Claude API alias with no date suffix, `claude-opus-4-5`.

```
Model ID: claude-opus-4-5-20251101
Alias:    claude-opus-4-5
```

Claude Opus 4.5 is deprecated and retires on January 22, 2027, with Claude Opus 5.6 as the recommended replacement.